**When a database restore is the right tool in self-hosted Claude Managed Agents**

Self-hosted Claude Managed Agents is available by request: you ask your Anthropic account team for access. An operator of such a deployment can restore a database backup, which replaces the deployment's database with the backup and starts the release that the backup came from.

Two situations lead to a restore. The first is a rollback: you upgraded, you want the old release back, and the old release refuses the database that the upgrade migrated. The second is a restore with no change of release. The procedure speaks of an "old" and a "new" release, and in this second case both words mean the release that you run.

Weigh the cost before deciding, because everything that clients have written since the backup started is discarded.

| What is affected | Result of the restore | What to do |
|---|---|---|
| `/workspace` files of sessions created since the backup | Lost unless copied | Copy the files |
| Files API outputs written after the backup | Lost | Download the ones you need while the new release is still running |
| Unfinished turns | Run again | Expect that their tool calls can repeat |

Timing matters most for the Files API outputs. The download belongs before you stop the new release, so list the outputs that you need at the moment you decide to restore.

For unfinished turns, think about what your agents' tools do. If a turn was in progress and had already made a tool call, that same call can be made a second time when the turn runs again after the restore.